**How do I tell Claude Platform on AWS which workspace I mean when streaming a Managed Agents session's events? The URL has no spot for it.**

You pass it as a header. Anthropic's example request to the beta Stream Events endpoint on Claude Platform on AWS includes this curl line:

```bash
-H "anthropic-workspace-id: $ANTHROPIC_AWS_WORKSPACE_ID"
```

The header name is `anthropic-workspace-id`, and its value in the example comes from the `ANTHROPIC_AWS_WORKSPACE_ID` environment variable. You're right about the URL: `https://aws-external-anthropic.$AWS_REGION.api.aws/v1/sessions/$SESSION_ID/events/stream` contains the region and the session id but no workspace. Google Cloud (Anthropic managed) is arranged differently, with the workspace id written into the URL path. In the AWS example the workspace header is sent together with SigV4 signing and the `anthropic-version` and `anthropic-beta` headers.